JetBrains, which bundles Anthropic's claude-api skill, said that with the Claude API skill, developers on JetBrains IDEs and Junie can turn a Claude API upgrade into a guided IDE workflow. According to JetBrains, this gives teams a stronger first pass and helps avoid version-specific mistakes that normally show up in cleanup rounds. Its example was a migration to Claude Opus 4.7.